ARIA, short for Adaptive Runtime Intelligence, is an AI system that continuously watches factory machines and generates custom diagnostics and repair plans the moment trouble appears. It turns an experienced maintenance engineer's instincts into a tool meant to be affordable and fast to set up. Idriss Benguezzou and Adam Hnaien built it, and it won the Best Use of Claude Managed Agents prize at Anthropic's Built with Opus 4.7 Claude Code hackathon, whose winners were profiled on June 15, 2026.